**Resuming a saved conversation fails**

A stored Claude API conversation is reloaded by a job that sends no betas. One of its assistant turns was produced under server-side fallback, the beta where the API hands a refused request to another model, and that turn holds a `fallback` content block. Without a `server-side-fallback` beta, the API doesn't accept a block of that type in replayed history. The job gets a 400 `invalid_request_error` with this text:

```text
messages.{i}.content.{j}: Input tag 'fallback' found using 'type' does not match any of the expected tags: {tags}
```